**Some requests may sit outside Legacy ZDR eligibility**

Does eligibility for Claude Opus 5.6 under legacy zero data retention (Legacy ZDR) reach every request an organization sends? Not necessarily. One category of request is subject to separate Legacy ZDR rules, and the organization's eligibility might not extend to it. That category is requests the organization makes under the Cyber Verification Program, so a participant reads the program's rules before treating those requests as covered.